**The model asked for three tools at once during MCP sampling, and one is slow. Can my server send back two results now and leave the third unanswered?**

Not under the Model Context Protocol proposal SEP-1577 (created 2025-09-30). It says `CreateMessageRequest.messages` MUST be balanced: any "assistant" message holding a `ToolUseContent` (a tool call, with `id: $id1`) needs a "user" message holding a `ToolResultContent` that refers to the same id, which the proposal writes as `tool_result_id: $id1`. The rule is a requirement for Claude API implementation, where parallel tool calls must all be responded to in one go. Wait for all three results before calling `sampling/createMessage` again. SEP-1577 doesn't reflect later protocol changes, so check field names in the current MCP specification.